Local tool JSON schema validation in the Anthropic Java SDK is the check that the beta `MessageCreateParams` builder's `addTool()` method applies by default to the schema derived from a tool class. Its rules are close to the subset of JSON Schema that the Claude API supports, but the two are not identical. As examples of the difference, the local check rejects `pattern` and `default`.